# Why does `unwrap()` raise `WebhookVerificationError` for my Claude Managed Agents webhook?

**Symptom.** A Flask app using the Anthropic Python SDK answers Claude Managed Agents webhook deliveries (beta) with 400 from this block:

```python
try:
    event = client.beta.webhooks.unwrap(
        request.get_data(as_text=True),
        headers=dict(request.headers),
    )
except standardwebhooks.WebhookVerificationError:
    return "invalid signature", 400
```

**What the error means.** `unwrap()` verifies the signature and parses the event together. It fails for two reasons: the signature is invalid, or the payload is older than 5 minutes. The same helper exists in every SDK apart from C#, named `Unwrap()` in Go and `verify()` in Rust.

**Checks, in order:**

1. **The environment variable.** `anthropic.Anthropic()` reads `ANTHROPIC_WEBHOOK_SIGNING_KEY` from the environment. It must hold the `whsec_` secret that was shown when this endpoint was created.
2. **The endpoint.** Open the Webhooks page in the Claude Console (`platform.claude.com/settings/webhooks?workspace=default`) and select the workspace in the picker. Each endpoint lives in one workspace, so confirm you are looking at the one that points to your URL. An endpoint added to replace an old one has its own secret, and the old value must be updated.
3. **The headers.** Each delivery includes `webhook-id`, `webhook-timestamp` and `webhook-signature`. Pass the request's headers through with `headers=dict(request.headers)`.
4. **The body.** Hand `unwrap()` the request text from `request.get_data(as_text=True)`, as shown above.
5. **The age.** A delivery you captured earlier and resent for testing is rejected as stale once it is more than 5 minutes old.

**Setup reminder.** Install the extra with `pip install "anthropic[webhooks]"` and add `import standardwebhooks` so the `except` clause can name the exception.